An engineering manager is deciding whether to keep building tooling around an AI coding assistant or simply wait for better models to arrive.

The team at LG CNS, LG Group's IT services arm, treats the two as layers that compound. It built a harness around Claude Code, meaning an engineering orchestration layer that links legacy analysis, code generation, testing, verification and quality management. In Anthropic's case study of the company, Hyosup Bae, Director and Head of Build Center at LG CNS, forecast: "The model gets more capable, the harness becomes more sophisticated, and as the two evolve together, the quality and scale of modernization outcomes we can deliver to customers will continue to improve."

Sophisticated does not mean heavy here. LG CNS keeps its harness thin and multi-layered, and Bae warned that an overly thick one constrains the model's performance and increases token consumption.